No errors appear in the logs of a crop advisory service for farmers, yet its spending on retried requests keeps climbing. The service runs on Claude Sonnet 5.5 and resends refused questions, with long cached field histories, to a second model.

It uses fallback credit, a Claude Platform beta (header `fallback-credit-2026-07-01`) in which the retry redeems a refusal's credit token so that cached tokens are billed as cache reads. Its retries are best-effort, meaning that they succeed at the normal price when the token fails. The farmer gets an answer while the discount is lost, and a retry served at the normal price is never credited later. The developer should log this field from the retry's response to find the cause:

```
usage.fallback_credit.status.reason
```

One thing to check is delay, since a token expires after 5 minutes.